A zoo's visitor-services developer got setup to pass on Friday and plans to let the installation credential lapse by itself rather than bother an admin. The install is an MCP tunnel in Claude Enterprise that gives Claude access to an animal-feeding-schedule MCP server.

That credential is a setup token, and waiting leaves it usable. Until it's revoked or expires, whoever holds it can add or revoke a certificate authority (CA) on the tunnel. A forward proxy that intercepts TLS can read any setup token as well.

Revoke it as soon as setup passes. Ask an Owner to do so under **Setup tokens** on the tunnel's page; a running install doesn't need the token. Revocation leaves in place any CA that the token added, so also print each install's CA fingerprint and have the Owner compare them with **Certificates** on the same page.